**Planning with advice, then executing without it**

Consider a Claude API agent that takes guidance from an advisor model while planning and should work alone afterwards. Leaving the beta advisor tool out of `tools` stops the model from calling the advisor, and the planning-phase `advisor_tool_result` blocks are still accepted. The request may nonetheless fail with a 400 if a consultation has not finished, or if the history-editing check is enforced and the change to `tools` has invalidated earlier thinking blocks. Acceptance of the old result blocks also has a condition: the request continues to send the beta header `advisor-tool-2026-03-01`.